**Is it safe to assume that agents a workflow invents can reach my MCP server, and do I need to hand them credentials separately?**

They get it, but don't treat that as a contract. In Claude Managed Agents (beta), an agent defined by a workflow is called an inline agent. Its tools, MCP servers, and skills are a subset of those of the session agent, the agent your session runs. It receives all of them, though the API doesn't guarantee that.

For its MCP servers, the inline agent uses the credentials the session resolves for them. Its tools keep their permission policies, and it runs on the session agent's model.